**Outlook 2016 and 2019 with Claude for Outlook**

Outlook 2016 and 2019 perpetual or volume-licensed editions are not supported versions for the Claude for Outlook add-in. These editions can run add-ins in an older browser engine, and the Claude pane may stay blank in them. Two routes fix it: update to a current Microsoft 365 subscription version of Outlook, or open your mail in Outlook on the web.